Tuning a job-posting categoriser on the Claude API, a developer picks the lowest-scoring cases as the practice set and hopes for a 5-point gain. The eval has 25 cases run twice each. Practice scores climb while held-out scores stay flat.

Two defects here make numbers actively misleading, so both rank at the top of an eval audit. One is a train/test split selected by score: low-scoring cases "improve" on re-run by chance alone. The small fix is to re-draw the split at random, stratified by `tags[0]`. The other is a noise floor larger than the effect sought. For a pass-rate, the noise floor is roughly `1/sqrt(n·R)` for n cases and R reps, so 25 × 2 gives about ±14 points and 100 × 2 about ±7. Both exceed 5. More reps is the cheapest lever, followed by more cases.